**How the Cloudinary plugin draws on official references**

Keeping responses accurate and backed by official references is the purpose that the Cloudinary plugin's marketplace listing gives for one of the plugin's skills. That claim about accuracy is the listing's own. The skill pursues this aim by retrieving Cloudinary's docs live. It is called the documentation skill, and it ships in the Cloudinary plugin for Claude alongside a transformations skill for delivery URLs.